Lab results or imaging findings on their own are never grounds for coding a complication, and the level of detail in a diagnosis code follows the clinician's own documentation. A note that names a condition without a subtype gets an unspecified code, while a note that states the subtype gets a specific code. This is the documented specificity rule applied by the ICD-10-CM Coding Skill, one of the skills in the Claude for Healthcare plugin.